The floor-plan agent at an interior-design startup is back on, and two odd things show up. Its own conversations sit still, while a project-planner agent that delegates to it is already producing new layouts.

Both behaviors are expected on a self-hosted Claude Managed Agents server. Once an agent is unpaused, each of its own sessions waits, either for a message or for the answer to an open call. Custom tool calls and calls awaiting approval can remain open even when the agent's status is `paused`, so some sessions need that answer. The exception is a session whose workflow run ends, which can make the agent start a turn with no message.

The project planner is a coordinator, an agent that lists this one as a subagent. A coordinator's session can run the agent's work at once, so the developer should expect activity there right after the unpause.